**Update Bundle Repositories: read, merge, send**

Update Bundle Repositories, in the Claude Tag API (beta, Claude Enterprise organizations only), takes a Bundle's write access list, its read-only list, or both. A list in the body replaces the stored one, with order, letter case, and repeats ignored, while a list left out of the body stays unchanged. Any entry absent from a sent list is removed, including entries that someone added in claude.ai. A client holding its own copy should read the current list first, merge in the entries to keep, and then send.